Some nights a dependency-upgrade tool finishes suspiciously fast and reports every repository as "passed." It uses dynamic workflows in Claude Managed Agents (beta), where the agent writes a workflow of phases and starts a run of it. No API stream or endpoint returns that workflow. Once the work is done, a `user.message` can ask for it, which is a paid turn and yields the agent's own copy rather than a record:

```text
Print the workflow that you started the run with, word for word, in one code block. Do not start another run.
```

Three flaws are worth hunting for. A phase may depend on a list that can be empty, such as repositories needing upgrades. The prompts written for the workflow's agents may define "passed" or "confirmed" loosely. One phase may also return values, such as test counts, that no later phase uses or checks.